**Expiration of a Claude gift subscription**

A Claude gift subscription expires 365 days after the purchase date. The count starts on the day the gift was bought, not the day the recipient first opens the email or link. One situation is treated differently: a recipient with an active subscription through the iOS App Store or Google Play Store must wait for it to end before redeeming, and the gift won't expire during that wait.